Moving a Zoom Video SDK app's flow from WinForms to WPF changes only what happens after the C++/CLI wrapper hands over a Bitmap. Interop code in C# must produce a BitmapSource from it, using either a PNG stream or a WriteableBitmap, then apply `Freeze()` and raise an event that WPF can consume. `MainWindow` takes that BitmapSource, confirms thread safety with `Dispatcher.CheckAccess()`, and assigns it to `Image.Source`. The Zoom plugin in Anthropic's knowledge-work-plugins GitHub repository lists these differences in the WPF Flow Summary of its Video SDK Windows UI Integration Guide.